A software architect who recently joined a pharmaceutical company from retail proposes shipping an AI system quickly and handling the regulators' expectations in a later release.

Anthropic's Enterprise AI Transformation Guide for Life Sciences advises against that order. It says to build compliance into the architecture from day one, for two reasons. Life sciences AI governance has to address frameworks that other industries never encounter. And retrofitting compliance after deployment is costly and sometimes impossible without rebuilding.

Among the frameworks the guide lists as most likely to apply are Good Practice (GxP) expectations and, for electronic records and signatures, 21 CFR Part 11. For the architect, following the guide means working out which frameworks apply and designing for them at the start, before the system is deployed.